On Claude Platform, the term Agent Skill refers to an organized folder whose contents are instructions, scripts, and resources, and whose purpose is to extend Claude's capabilities. The Claude API accepts two kinds. Pre-built Skills come from Anthropic, which maintains them. Custom Skills are ones that a developer has uploaded. Either kind is used in the Messages API together with the code execution tool.